**Design note: adopting Claude Models on Google Cloud (Anthropic managed) in C#, Java and Go services**

Three services will call Claude through Claude Models on Google Cloud (Anthropic managed), the Claude API that Anthropic operates behind a Google Cloud project. First-time setup comes before any code: a Marketplace subscription, two services enabled, and an Anthropic organization. All three clients are in beta.

**C# service.** The package is `Anthropic.GoogleCloud`, installed with `dotnet add package Anthropic.GoogleCloud`.

```csharp
using Anthropic.GoogleCloud;

var client = new AnthropicGoogleCloudClient();
```

**Java service.** Two artifacts are needed, `com.anthropic:anthropic-java` and `com.anthropic:anthropic-java-google-cloud`. They must sit at the same version, the latest one, so upgrades will move them together. The platform is selected by giving the client builder a backend, `GoogleCloudBackend`, from the package `com.anthropic.googlecloud.backends`.

```java
AnthropicOkHttpClient.builder().backend(GoogleCloudBackend.fromEnv()).build()
```

**Go service.** There are two valid routes. The first is `go get github.com/anthropics/anthropic-sdk-go/v2` with the import `github.com/anthropics/anthropic-sdk-go/v2/googlecloud`. The second suits code still on the bare module path, meaning the path without `/v2`: `github.com/anthropics/anthropic-sdk-go` at v1.83.0 or newer, importing `github.com/anthropics/anthropic-sdk-go/googlecloud`. Our service already imports the bare path, so it can either stay there or convert all of its imports at once. A partial conversion is ruled out because the two paths together fail to compile. Construction is identical on both routes:

```go
client, err := googlecloud.NewClient(ctx, googlecloud.ClientConfig{})
```

The call yields a `*googlecloud.Client` along with an error value.